# Following one request through Claude Managed Agents

Suppose a user types, "Rename the CSV files in the workspace and count their rows," into an application built on Claude Managed Agents, a beta feature of Claude Platform. Tracing that request shows which component does what.

Before the user arrives, an **Agent** already exists. It is a persisted configuration that the developer created a single time with `POST /v1/agents`. Nothing about this request creates another one.

The run begins when the application calls `POST /v1/sessions` and references that agent. This call is made for every run, and it yields a **Session**. Managed Agents provisions a container for the session, and that container becomes the agent's workspace.

Next, the application sends the user's sentence into the session as a user message. The agent loop that handles it runs on Anthropic's orchestration layer, not inside the container.

Renaming files and counting rows is tool work, and tool work happens in the container. A bash command that lists the directory executes there, as do the file operations that rename each CSV and any code that tallies the rows.

Throughout the run, the session streams events back to the application. The channel stays open in the other direction too: the application can send further user messages, and it also sends tool results in.

When a second user makes a similar request tomorrow, the application repeats only the session step. It calls `POST /v1/sessions` against the same agent, and the new session is provisioned with a container of its own.